A standalone skill in Claude is a skill you add on its own rather than as part of a plugin. It is available in every session, with or without a plugin. Plugins bundle skills and connectors for a role into one package, but neither piece depends on that bundle: skills and connectors both also exist outside plugins.